A developer's tutoring app replaces the early part of long sessions with a summary and then measures what is left. She wants her dashboard to group every failure related to those summaries.

In the Claude API the feature is compaction: a conversation is summarized into a `compaction` block, which later requests send first in `messages` in place of the messages it summarizes. The beta `POST /v1/messages/count_tokens` endpoint can return seven compaction codes in `error.details.error_code`. Six come with HTTP status 400:

- `compaction_block_ambiguous`
- `compaction_block_misplaced`
- `compaction_content_mismatch`
- `compaction_nothing_to_summarize`
- `compaction_signature_invalid`
- `compaction_tool_changes_mismatch`

The seventh, `compaction_unavailable`, comes with HTTP status 529. A filter on status 400 alone would miss it, so she groups by the code. The endpoint accepts the `compaction` parameter and ignores it, counting `messages` as sent.